If the Plugins & skills page in Claude Enterprise organization settings shows no Add menu or availability settings, and publish requests can't be approved or denied, that matches the read-only form that a custom role gets from the Libraries admin permission at View. Libraries at either View or Manage is also the requirement for the Connectors page. The Directory page lists a different requirement, which is Directory management at the Manage level.